Priya is building a desktop note-taking app and has written a small helper program that searches her users' notebooks. She wants the app to start the helper on demand and talk to it directly, and she has been sketching a home-made scheme for passing text back and forth.

The Model Context Protocol (MCP) already defines this arrangement as the stdio transport. Under specification version 2026-07-28, the client (her app) launches the MCP server (her helper) as a subprocess, and the two communicate over that subprocess's standard streams. The direction of each stream is fixed. The server reads JSON-RPC messages from `stdin`, which is where the client writes. The server writes its own JSON-RPC messages to `stdout`, which is where the client reads. Priya's app therefore spawns the helper and keeps hold of both streams for the whole conversation.